A legal operations engineer uses the contracts skill from Anthropic's healthcare plugin and wants to inspect what it has stored. She searches for a folder called "contracts", finds nothing, and wonders why her second clone of the repository shows the same data as her first.

The contracts engine keeps its SQLite database here:

```
~/.claude/data/healthcare/documents/data.sqlite
```

The directory takes the server's name, `documents`, rather than the skill's name, `contracts`. The database is shared across checkouts, which explains what she saw in her two clones. It is safe to delete, and the engine's schema version check tells users to do the same thing.

When she needs the name of a corpus (a set of contract documents), the contracts `verify` skill says to query `corpus_documents.corpus`, where those names live, before assuming one.